`$ANTHROPIC_GOOGLE_CLOUD_PROJECT` and `$ANTHROPIC_GOOGLE_CLOUD_WORKSPACE_ID` hold the project and workspace ID for a List Sessions call on Google Cloud (Anthropic managed). List Sessions is the beta Claude API endpoint that lists Managed Agents sessions. In Anthropic's curl example, both values are segments of the URL path:

```
/v1/projects/$ANTHROPIC_GOOGLE_CLOUD_PROJECT/locations/global/workspaces/$ANTHROPIC_GOOGLE_CLOUD_WORKSPACE_ID/invoke/v1/sessions
```

The Claude Platform on AWS example places the workspace ID differently, in a header:

```bash
-H "anthropic-workspace-id: $ANTHROPIC_AWS_WORKSPACE_ID"
```